**I've inherited three configs with three different AWS hostnames, all supposedly for Claude. How do I tell which service each one talks to?**

The hostname identifies the service, and each service has its own API format:

```text
aws-external-anthropic.{region}.api.aws   Claude Platform on AWS
bedrock-mantle.{region}.api.aws           Amazon Bedrock (bedrock-mantle)
bedrock-runtime.{region}.amazonaws.com    Amazon Bedrock (bedrock-runtime)
```

The first serves the Claude API, with paths of the form `/v1/{endpoint}`. The second serves the Messages API at `/anthropic/v1/messages`. The third serves Bedrock's Converse and InvokeModel APIs.

When you move a `bedrock-mantle` config to Claude Platform on AWS, update the path along with the host, because the `/anthropic` prefix belongs to the Bedrock path. The `bedrock-runtime` host is also the only one of the three that ends in `amazonaws.com`.